Screenshots in a dated folder are how a developer at a genealogy-research startup tries to notice whether old records of Anthropic staff views ever change. The startup's family-history summarizer uses the Claude Messages API and has Access Transparency, the feature for eligible customers that reports such views through the Compliance API Activity Feed.

The organization's transparency log, in beta, does this job properly. It is an append-only, signed record, and the startup can verify it independently of Anthropic's serving systems. Each Access Transparency event recorded after the log is created is also committed to it, which makes those events tamper-evident.

The creation time matters. The commitment applies only to events recorded after the organization's log exists, so the developer should not expect older events to be in it.